`setMcpServers()` became stricter in version 0.3.352 of the Claude Agent SDK for TypeScript. That release changed the function to refuse an MCP (Model Context Protocol) server whose `type` is empty or null, and to report the refusal with a clear error. An app that passes servers to `setMcpServers()` should not leave `type` as an empty value or as null.